Ingrid manages email for a publishing house. A colleague connecting five tools for Claude asks her for five mailboxes, one per tool, and wonders whether the names must follow a special format.

One mailbox is enough. Claude Tag, which is Claude working in Slack channels on Team and Enterprise plans, uses its own account in each tool other than GitHub, and Claude keeps a single email address for all of them.

Ingrid opens the company's email admin console and creates a new user just as she would for a new hire. Any address works, for example `claude@yourcompany.example.com`. Each tool invitation and verification email for Claude arrives in that inbox. For the second tool and beyond, her colleague skips this step and begins by adding Claude to the tool as a member.